**Limiting models and effort for a group**

To decide which Claude models a group may use, a Claude Enterprise admin edits the custom role assigned to that group. The same step can cap the effort level separately for each model and can pick the role's default model and default effort level, although none of those extras is required. This is the model configuration step of creating or editing a role, carried out on the Models tab.